Before switching models, a technical writer likes to reread the last few lines of the conversation while the picker is open. She works in Claude Code's fullscreen mode, and lately the text behind the picker fades so much that she closes the dialog, reads, and opens it again.

That fading came with Claude Code 2.1.353 (December 18, 2026), which made dialogs such as `/model` dim the transcript in fullscreen. Third-party providers were excluded, so a coworker who connects through one wouldn't see the effect. An environment variable switches the dimming off when it is set to `0`:

```bash
export CLAUDE_CODE_DIM_BEHIND_DIALOGS=0
claude
```

With `CLAUDE_CODE_DIM_BEHIND_DIALOGS=0` set, the transcript stays undimmed behind `/model` and similar dialogs.